`count_tokens`, served by the Claude API at `POST /v1/messages/count_tokens`, measures input in tokens, the units in which a model counts text. It accepts messages and reports an accurate count against a named Claude model. The count is model-specific, so the request should carry the same model ID that the application will use for inference, meaning the real call that generates a response. If a support bot runs on `claude-opus-5-6`, its prompts are counted with `claude-opus-5-6` as well.